**Does the MCP Inspector handle extensions, or only the base protocol?**

*My server uses Tasks, and I'm starting on an MCP App as well. I'd like to know whether I can test those in the Inspector before I go looking for another tool.*

It handles both of those. On top of the base Model Context Protocol, the MCP Inspector supports five official extensions: MCP Apps, Skills, Tasks, Events and Enterprise-Managed Authorization. MCP Apps are rendered in the web client, so use that client for your App. The Inspector also reads Server Cards (SEP-2127), which it uses to import, compare and check HTTP servers.